Ingrid is reviewing a colleague's draft `gateway.yaml` that points their Claude apps gateway at Claude Platform on AWS. The draft has credentials and a region but no workspace and no URL, and she wants to know what is really missing.

An `anthropicAws` upstream has two required fields. The first is `region`, written in lowercase letters, digits, and hyphens, from which the gateway derives `https://aws-external-anthropic.<region>.api.aws`. The second is `workspace_id`, which is sent as a header on every request because the platform requires it. The draft needs the workspace, while the URL is optional: `base_url` only overrides the derived endpoint.

```yaml
upstreams:
  - provider: anthropicAws
    region: us-east-1
    workspace_id: wrkspc_...
    auth: {}
    # base_url: https://aws-external-anthropic.us-east-1.api.aws
```

The provider requires Claude Code v2.1.198 or later.